**I have a deny rule for an Anthropic skill. Does it still hold if Claude Desktop ships that skill as a plugin?**

It does from Claude Code 2.1.283 on. A deny rule written as `Skill(anthropic-skills:<name>)` now also blocks the named skill when Claude Desktop delivers it in the form of a plugin. The same release widened a second kind of rule: a deny written as `Skill(skill:<name>)` now matches the skill's alias and its display name. The two patterns are:

```
Skill(anthropic-skills:<name>)
Skill(skill:<name>)
```

Both changes concern deny rules.